More than half of organizations, 57%, were deploying AI agents for multi-stage workflows when Anthropic reported its survey results on December 9, 2025. Cross-functional processes that ran across multiple teams stood at 16%. Both numbers come from the survey that Anthropic and the research firm Material carried out for the 2026 State of AI Agents Report.